A blanket yes, in Claude for Manufacturing's `approval-gates.md`, is a reply such as "Yes, strip the Rev 2 suffix. And assume the same for everything else." The skill applies every class of fix already shown in that conversation with its rule, count and example rows. Any class not yet shown is presented and asked about first. Classes with no automatic fix, namely duplicates, orphans and one-sided records, are never applied by any yes. The reply lists each applied class with its count and says the verbatim values are kept so the change can be undone.